The Claude for Manufacturing plugin treats connector authentication as always owner-initiated. Its `known-systems.md` reference says the plugin never attempts a connection on anyone's behalf. As a result, the question "did you try connecting it?" has a single answer: no, followed by the setup steps for the person who can make the connection.